The 400 error on Claude Sonnet 5.6 (`claude-sonnet-5-6`) has two kinds of causes that Anthropic's reference for the model calls out. The first kind is request settings, with forced tool use, prefill and sampling parameters given as examples; the migration guide covers these under "Request requirements". The second kind is editing earlier turns of a conversation while sending thinking blocks back, which the "Preserved thinking" page explains. One group concerns how the call is configured, and the other concerns the history it carries.